A surf shop posts an agent-written wave outlook at dawn. Tuesday's post never appeared, and the owner shrugged it off as a glitch. By Friday there was still nothing, and no further attempts had even started.

The dawn job is a scheduled deployment in Claude Managed Agents (beta), and the model that it used had been retired. Retirement costs such a deployment more than one run: the next scheduled run fails, and then the deployment stops starting sessions.

Two changes are needed. First, update the agent to a supported model, resending settings such as `effort` that should be kept. Second, move the deployment to the new agent version, because scheduled deployments keep the old version after an agent update. Claude Managed Agents doesn't switch models by itself, so both steps are best finished before the retirement date on the Model deprecations page.